# Troubleshooting: Safety Cases API message reads fail on AWS or Google Cloud

This entry covers the beta Safety Cases API on Claude Platform on AWS and on Claude Models on Google Cloud (Anthropic managed). A message read fetches one flagged message, by its `item_id`, so that your team can investigate a Safety Case from Anthropic. The same limits govern every read on both platforms.

**Reads start returning 429.** Your organization has gone past 40 message reads per minute. The allowance belongs to the organization, so count the reads from all of your tools together and pace them under 40.

**Every read fails, and your client sets `anthropic-user-profile-id`.** Remove that header. On these two platforms a message read that includes it fails, whichever message you ask for.

**A particular message can't be read, and no Safety Case mentions it.** The API serves a message only if one of your Safety Cases lists it. Take the IDs from the Safety Case's `transcripts` list.

**A listed message can't be read, and it was sent with a user profile.** Messages of this kind are out of reach for API reads on AWS and Google Cloud, and adding the profile header does not help. Check whether the workspace has a Case bucket. If it does, open the message's Transcript file in that bucket and investigate from there.

Time spent on failed reads comes out of the response window: your response is due within 7 calendar days of the Safety Case's `created_at`.